**Choosing an address to receive organization events**

An address that receives Claude API organization webhooks (beta) has to meet several rules. The host must be a public domain name, so an IP address doesn't qualify. The scheme is HTTPS and the port is 443. The address must also differ from that of every other enabled organization webhook endpoint in your organization. A value such as `https://example.com/anthropic-webhooks` shows the form, and it goes in the endpoint's `url` field.